The iOS Video SDK skill is one of the platform skills in the Zoom plugin, a partner-built Claude plugin kept in Anthropic's knowledge-work-plugins repository on GitHub. The plugin as a whole helps with planning, building and debugging Zoom integrations. This particular skill is meant for building custom iOS video experiences, and it names both UIKit and SwiftUI as the interface frameworks such an app may use. Its overview file is `partner-built/zoom-plugin/skills/video-sdk/ios/ios.md`.